A hotel group's reservations specialist was written to chat with guests, so its prompt gives it a name and a warm greeting. Now the main agent calls it as a tool, and the developer, Lena, finds a greeting inside a returned finding.

Step 4 of the skill in Anthropic's single-agent-loop-kit repository says to tell the subagent who it is talking to: it is called by another agent and never speaks to the user. That text can be added when the tool calls the subagent, from one shared file.

If the subagent's own prompt gives it a persona, greetings or a way of addressing the user, those lines come out. They contradict the new instruction and can end up inside the conclusion. Apart from that, Lena leaves the prompt as its owner wrote it.